**Briefing: the "Self-hosted sandbox demo" agent and where its tools run**

*What it is.* "Self-hosted sandbox demo" is the agent of the Docker example in the anthropics/claude-quickstarts repository, found at `managed-agents/self-hosted-sandboxes/docker`. The file `agents/sandbox-demo.md` defines it, sets `model: claude-opus-5-5`, and gives this description: "A general assistant whose tools run in a Docker container you host".

*How sessions run.* The host machine runs `ant beta:worker poll` against a self-hosted environment. For each session it claims, a short-lived Docker container is started with `ant beta:worker run` as its entrypoint. That process, the worker, serves the session's tools.

*What Claude is told.* The system prompt casts Claude as a demo assistant inside a self-hosted sandbox, which it explains as a fresh Docker container for every session. It lists what the container offers: bash, ripgrep, git, curl and jq. It also names `/workspace` as the working tree and says that this tree persists across the messages of one session.

*The requirement on tools.* The agent's configuration must contain this declaration:

```yaml
tools:
  - type: agent_toolset_20260401
```

The entry is mandatory, and no other toolset can take its place, because `agent_toolset_20260401` is the one that `ant beta:worker run` serves from within the container.

*What goes wrong otherwise.* A server-default toolset contains tools the worker does not own. A session using it stalls, waiting on those tools. If a session in this demo hangs after the agent file has been modified, the `tools` declaration is one line to compare against the original.